The plate reader and qPCR schemas of the Allotrope Simple Model (ASM) are both listed in the schema overview of the instrument-data-to-allotrope skill in Anthropic's bio-research plugin. `plate-reader/REC/2024/06/plate-reader.schema.json` has the key fields `absorbance`, `fluorescence`, `luminescence`, `well-location` (A1-H12) and `plate-identifier`. For qPCR, `pcr/REC/2024/06/pcr.schema.json` has the key fields `cycle-threshold-result`, `amplification-efficiency`, `melt-curve-datum` and `target-DNA-description`.